**Fields of the `browser_toolset_20260801` entry**

The `browser_toolset_20260801` entry declares the browser use tool in the `tools` array of a Claude Messages API request. In addition to `type`, it accepts `configs`, `cache_control` and `allowed_callers`. `configs` is an object whose keys are member names, a member being one of the individual tools in the toolset, such as `navigate` or `file_upload`. The value under each key accepts two fields, `enabled` and `defer_loading`.

```json
{
  "type": "browser_toolset_20260801",
  "configs": {
    "file_upload": { "enabled": true }
  }
}
```